**Q: "Shared values" is easy to say. Did anyone at Syracuse University give concrete reasons for trusting Anthropic?**

Andrew Joncas, Syracuse's Assistant Vice President of Enterprise Data and AI, gave specifics in Anthropic's case study. As evidence that Anthropic aligned with the university's values, he cited two things: Anthropic's open publication of the MCP standard, which Syracuse uses for custom connections that retrieve data, and its willingness to share unflattering test results.

There was also a practical episode. When Syracuse's team raised a need for enterprise-scale Claude Code quotas, Anthropic responded within a week with a beta program. "It's one thing to be heard and written down on a piece of paper," Joncas said, "and another where someone comes back and actually gives you a solution."